`SandboxManager` is the main entry point when the Anthropic Sandbox Runtime is used as a library. Import it with the `SandboxRuntimeConfig` type from `@anthropic-ai/sandbox-runtime`. `initialize(config)` starts the proxy servers, `wrapWithSandbox` returns a command with sandbox restrictions applied, and `spawn` runs it in a shell. Calling `SandboxManager.reset()` is optional, since cleanup happens automatically on process exit.

```typescript
import {
  SandboxManager,
  type SandboxRuntimeConfig,
} from '@anthropic-ai/sandbox-runtime'
import { spawn } from 'child_process'

const config: SandboxRuntimeConfig = {
  network: {
    allowedDomains: ['example.com', 'api.github.com'],
    deniedDomains: [],
  },
  filesystem: {
    denyRead: ['~/.ssh'],
    allowWrite: ['.', '/tmp'],
    denyWrite: ['.env'],
  },
}

await SandboxManager.initialize(config)
const sandboxedCommand = await SandboxManager.wrapWithSandbox(
  'curl https://example.com',
)
const child = spawn(sandboxedCommand, { shell: true, stdio: 'inherit' })
```